# Reading a cURL call to the Claude API, one flag at a time

Here is a complete request to the Messages endpoint of the Claude API, sent as raw HTTP from a shell. Raw HTTP is the route to take in a language that has no official SDK.

```bash
export ANTHROPIC_API_KEY="your-api-key"

curl https://api.anthropic.com/v1/messages \
  -H "Content-Type: application/json" \
  -H "x-api-key: $ANTHROPIC_API_KEY" \
  -H "anthropic-version: 2026-10-21" \
  -d '{
    "model": "claude-opus-5-6",
    "max_tokens": 16000,
    "messages": [
      {"role": "user", "content": "Name three rivers in Portugal."}
    ]
  }'
```

**The URL.** `https://api.anthropic.com/v1/messages` receives the conversation and returns Claude's reply.

**First `-H`.** In cURL, each `-H` flag adds one HTTP header. `Content-Type: application/json` declares that the text after `-d` is JSON. The Claude API requires this declaration on raw HTTP requests.

**Second `-H`.** Authentication happens through `x-api-key`, and the value is your API key. The argument is wrapped in double quotes so that the shell replaces `$ANTHROPIC_API_KEY` with the key exported on the first line.

**Third `-H`.** `anthropic-version` selects the API version. It is a required header, and its value is `2026-10-21`. The model is chosen elsewhere: `claude-opus-5-6` (Claude Opus 5.6) is named in the `model` field of the body, and the version header describes the API itself.

**The `-d` flag.** It carries the JSON body with the model, the `max_tokens` limit and the messages.

These three headers are the full set for a basic call. Two situations add to it. A request that uses a beta feature also sends `anthropic-beta`, and a key scoped to the whole organization also needs `anthropic-workspace-id`, except on Admin API requests, which refuse that header.